Compaction on demand and compaction at a token threshold, both beta features of the Claude API that summarize older turns, suit different applications. Compaction on demand fits an application that needs to control when compaction occurs, cannot pause while a summary is written, or must keep recent turns along with their thinking. Compaction at a token threshold fits one that wants the API to manage context inside ordinary requests.